Agents that start process steps on schedule and escalate the exceptions were due to enter a pilot in Q4 2026, under a plan described in an Anthropic case study. Two client-facing products were already being brought out when it was written: a tool for reading and routing incoming client email, and an AI assistant through which clients query their own fund data. Each sits on the same Claude-based platform, belonging to the fund administrator Alter Domus.